**Dispatcher logs `failed to convert object version` on GKE**

Three symptoms appear together on a GKE cluster at 1.37.2-gke.1325000 running self-hosted Claude Managed Agents sandboxes. Sessions neither get a sandbox nor resume one. The `cma-dispatcher` log contains `failed to convert object version` along with `connection refused`. And `kubectl api-versions` still lists both Agent Sandbox API versions, although this GKE version removes `v1alpha1`. The cause is an Agent Sandbox resource type that still recorded `v1alpha1` when the cluster got there, which blocks GKE's update of it. Check a type's record in `status.storedVersions`:

```sh
kubectl get crd sandboxes.agents.x-k8s.io -o jsonpath='{.status.storedVersions}'
```